`ManagedAccountResourceControlPolicy` is an AWS-managed resource control policy (RCP), and its statement `DenyAnyoneOutsideMyOrgAndAWS` denies principals outside the organization. Accounts created with **Sign up for AWS (new)** belong to an organization that has this policy. Such an account needs an exception for Anthropic's AWS account before customer-owned storage on Amazon S3 for Enterprise Frontier Safeguards (beta) works. For any other account, ask the team managing your AWS organization's policies whether an RCP denies AWS STS actions to outside principals. Ask early, since another team often makes the change.